**`domain_already_exists`: status, message and the ID it returns**

`domain_already_exists` is how the Claude Tag API reports a duplicate among a Bundle's domain entries, the items that allow or block hosts. It can answer a request that adds an entry or one that updates an entry. The status is `409`, and the message is:

```text
another Bundle Domain of the bundle has the same match and action
```

The response identifies the entry that the Bundle already has through `error.details.domain_id`. The Claude Tag API is in beta, for Claude Enterprise organizations only.